A change-management lead has been handed a new AI tool and a vague instruction to "get everyone using it." He needs a real example of a timetable and a measurable goal to propose to his sponsor.

IG Group's rollout of Claude for Work, described in Anthropic's case study, offers both. The team designed a phased implementation plan that ran from December to April. It included tiered training programs and specific adoption targets, and the aim was at least 60% adoption across the organization. The case study says the strategy was designed to maximize adoption and impact.

The lead can borrow the three elements when drafting his own proposal: phases spread over a defined period, training organized in tiers, and a stated adoption target. He should note that 60% was IG Group's target, a minimum it aimed for.